The internal meeting client ran fine until a release engineer moved it to a newer version of its desktop framework and packaged an installer. Now the compiled component that talks to the meeting service refuses to load.

For an app using the Zoom Meeting SDK on Electron, the Zoom plugin's troubleshooting guide calls this a native addon load failure, a native addon being a compiled module that the app loads. The guide, part of the anthropics/knowledge-work-plugins repository, gives three steps. The engineer should check Electron/Node ABI compatibility, where ABI means the binary interface that compiled code relies on. Next comes rebuilding the native modules for the Electron version actually in use, which in this case has just changed. Finally, the engineer should confirm that the platform binaries are present in the package/runtime paths, which means inspecting what the packaged build contains.